# Review comments on a Python access report for Claude Enterprise

This pull request upgrades the Python SDK to a release that sends API version `2026-10-21` by default. The report calls the Claude Enterprise RBAC (role-based access control) and Analytics endpoints with a scoped key that the primary owner created in claude.ai. Its helpers receive parsed JSON responses as dictionaries:

```python
def group_roles(group):
    return group.get("roles", [])

def member_group(member):
    return member.get("group_id")

def role_label(role):
    return role.get("name", "")

def row_email(row):
    return row["actor"].get("email")

def activity(response):
    return response.get("summaries", [])
```

**Blocking: all five keys are gone on this version.** The API returns no error when it drops them, and the `.get()` defaults hide the gap, so the report would come out blank while the job passes.

- RBAC groups now carry `role_ids` where `roles` used to be. This holds for create, list, retrieve and update.
- RBAC group members identify their group with `rbac_group_id`, on list, add and remove.
- RBAC roles expose `display_name` on list and retrieve.
- Per-user usage and cost reports in Claude Enterprise Analytics put the address in `actor.email_address`.
- Activity summaries in Claude Enterprise Analytics arrive under `data`.

**Requested change:**

```python
def group_roles(group):
    return group["role_ids"]

def member_group(member):
    return member["rbac_group_id"]

def role_label(role):
    return role["display_name"]

def row_email(row):
    return row["actor"]["email_address"]

def activity(response):
    return response["data"]
```

Indexing with brackets raises `KeyError` on a missing key, which gives the script the failure signal that the API doesn't send. Please update the test fixtures as well, because they still contain `roles`, `group_id`, `name`, `email` and `summaries`, and the old helpers pass against them.